# Troubleshooting: every Claude API request writes the whole conversation to cache

**Symptom.** A multi-turn application uses prompt caching, and `usage.cache_creation_input_tokens` (tokens written to cache, at the write premium) is close to the full conversation size on every request.

**Expected behavior.** Writes are charged only for tokens past the highest cache hit. A stable loop reads the accumulated history from cache and writes just what the most recent turn contributed.

**Possible causes.** Either something rewrites the prefix upstream of the `cache_control` breakpoint, or one of two causes applies that neither a diff of request payloads nor cache diagnostics (an opt-in server-side comparison of requests, available on some platforms) can locate. Eliminate those two first, since no diffing is needed to do so.

1. **Check the model.** Some Claude models strip thinking blocks from prior turns. If thinking is enabled and the model in use is one of them, the invalidation takes place on the server. The requests the application sends offer nothing to find.
2. **Check the turn shape.** The cache looks back over a window of 20 blocks for the previous entry. If one turn appends more than 20 positions, that entry falls outside the window and the full conversation is written again, even though the payload content is byte-identical. Count positions with care: a run of parallel tool calls collapses to a single position. Explicit breakpoints are the tool to use for turns this long, because automatic caching (the top-level `cache_control` field) can miss the earlier entry.

**If neither applies.** The prefix is changing before the breakpoint. Log consecutive request bodies, remove the `cache_control` markers, and compare the region that the requests share. The first difference there is the invalidation point.